**Tracing a session problem back to an unlisted address**

A Claude Managed Agents (beta) session that never receives its approval or tool result may be waiting on a server whose requests are refused. A session that sits queued or stalls may depend on a self-hosted sandbox worker, or a sandbox it launched, that is refused too. A session that runs on because an operator cannot interrupt it suggests that the person or script is blocked. In each case, check the organization's IP allowlist (beta, and first-party Claude API only for Managed Agents) for the missing address.